**Tunnel check shows our own CA was revoked. What do we fix first?**

*Comparing the engineer's list with Certificates on our Claude Enterprise MCP tunnel, I see our certificate authority has been revoked. We may also have a leaked connect token.*

Expect calls to keep failing until the CA is replaced. The order depends on the token: if a connect token leaked, have new connect tokens deployed first. After that, ask the engineer who runs the stack to follow the "If the CA was revoked" steps. One thing takes priority over this path. The Owner follows the first case that applies, so if the comparison also turned up an unknown certificate or token, one that no cluster or host uses and no Owner recognizes, respond to a compromised tunnel.